A driving school's enrollment chatbot, built on the Claude API, follows a prompt that scripts an answer for each of twenty expected questions. Then a parent asks whether lessons can be split between two teenagers. That question is not in the script, and the developer wonders whether to add a twenty-first entry or delete the script altogether.

Neither extreme meets what customer support with Claude requires. The prompt has to give Claude enough direction and context to respond appropriately, and it has to leave enough flexibility to handle a wide range of customer inquiries.

For the school, direction and context mean a role description in the system prompt, with lesson packages, prices and booking rules in the first `User` turn. Flexibility means supplying those facts as background that Claude can draw on, so a question nobody predicted can still be answered from them.